**My agent framework runs any tool call it sees and attaches the output. The turn paused with a token right after a complete tool call. Should it do that here?**

Not in the resuming request. With Resumable Messages, the beta Claude API feature that continues a paused turn with a resumption token, a complete `tool_use` block is sent back like any other complete block: inside the turn's `assistant` message, with no `tool_result` for it. So have your framework check `stop_details.resumption` first. While its type is `available`, return the `tool_use` block alone, set `resumption.token`, and send the request again. A response that stops with `stop_reason` `tool_use` is a different case: it has no `resumption` field, and you handle it by its stop reason.